A trivia-night company writes themed question packs in bulk, and its job tracker knows only two states: done, or waiting to continue. A few packs sit in the second state forever with nothing to continue from.

The tracker assumes too much about Resumable Messages, the Claude API beta (header `resumption-2026-10-08`) that lets a paused turn continue with a token. Putting `"resumption": {"type": "enabled"}` in a Message Batch request's `params` doesn't promise a token. A request can stop early without one, and a refusal in a batch never has a resumption token.

The company needs extra states. A pack counts as resumable only when its `succeeded` message has `resumption` in `stop_details` with `type` `available`. Early stops with no token go down a separate path, and refused requests are handled as retries of a refused batch request, since there is no token to send back.